A database administrator, Leila, was told that a rule now blocks agent sessions from connecting to the reporting database, yet connections keep arriving. She wants to see how the rule was left after its last edit.

The Claude Compliance API shows that in the `ccr_agent_proxy_rule_updated` activity, which records an update to an agent proxy rule, the object deciding what happens to a session's matching outbound requests:

```
GET /v1/compliance/activities?activity_types[]=ccr_agent_proxy_rule_updated
```

Three fields matter. The `action` is "allow", "deny", "require_approval" or "unspecified". The `mode`, which tells whether the rule is enforced, only observed or switched off, is "disabled", "enforce", "shadow" or "unspecified". The `protocol` is "http", "mysql", "postgres", "ssh", "tcp" or "unspecified". Leila reads all three together, checking that a "deny" action comes with "enforce" mode and the protocol her database uses.